# Briefing: design freedom and its limits in differentiated handouts

**Subject.** The `k12-lesson-differentiation` skill in Anthropic's k12-teacher-skills repository tells Claude how to design tiered worksheets on a Design canvas. It fixes the content and the page boundaries and leaves the look largely open.

**What is fixed: content.** The file `differentiation.json` supplies it. Everything in a document must reach its Claude Doc or its Design pages, and shared wording is reproduced word for word.

**What is open: appearance.** The blocks in `differentiation.json` "say what a thing is, not how it looks." A `workspace` block asks for room to write and nothing more, so Claude may design it as the page requires. The skill wants handouts that are warm, visual, generous and instantly clear about what to do first. Young readers get big, friendly type. The rule or big idea gets a place of honor, there is open room to write, and key words get a home-language gloss when the teacher named a language.

**Emoji.** Color, illustration, picture cues and emoji are all welcome. The Design type has a "never emoji" rule, but the skill explains that it concerns icons in polished design work, and that picture cues on a child's page are fine.

**Design systems.** Claude uses one if it is marked as the default or if the teacher names one. In any other case Claude does not raise the question.

**What is fixed: the page.** Height has to be budgeted before a page is written, since content beyond its limits gets cut off. A page is filled before the next begins, and the break occurs only when the next task or section won't fit or `differentiation.json` calls for one. A writing space or grid in last position stretches to the bottom margin, with the surplus height going to the writing area and never to a header.